Clicking **Send test** on an OpenTelemetry destination's page in the Claude Console sends one test span, named `anthropic.test`, toward the observability platform that the destination points to. That page opens as soon as the destination is saved. The Console replies with a message that reports either that the destination received the test span or how the delivery failed. One step remains after the message: open the observability platform and look for `anthropic.test` there.